**Q: Last I checked, `forceLoginMethod` only mattered for Claude Code logins in the terminal. Is that still how it works?**

That describes versions before v2.1.212, when only terminal logins applied `forceLoginMethod` or `forceLoginOrgUUID`. The managed setting `forceLoginMethod`, which restricts login to a specific method, now applies across the VS Code extension, the Agent SDK, `claude setup-token`, and `/install-github-app`.

There is a warning about the terminal itself. Don't rely on a `claudeai` or `console` value to block other logins at the terminal's interactive login screen, which developers reach by running `/login` or during first-run onboarding.